**Rule card: existing agreements and settings that affect EFS**

Enterprise Frontier Safeguards (EFS) is in beta, and what a company already has in place with Anthropic can limit where it is available. Three abbreviations appear below: PHI is protected health information, BAA is a Business Associate Agreement with Anthropic, and Legacy ZDR is Legacy zero data retention.

| What is already in place | Consequence for EFS |
| --- | --- |
| HIPAA readiness turned on | The organization can't get EFS. |
| The organization processes PHI | On Claude Platform, Claude Platform on AWS and Claude Models on Google Cloud (Anthropic managed), accepting the terms doesn't give it access. |
| A BAA | The PHI limit stays the same. EFS is also not currently available on Amazon Bedrock or on Claude Models on Google Cloud (Google managed). |
| A BAA together with Legacy ZDR | Use EFS in a new organization. |
| Cyber Verification Program | It can be combined with EFS. |
| Another Anthropic access program | Some can't be combined with EFS. |

The fourth row carries a warning. A company with both a BAA and Legacy ZDR must not confirm that its current organization is free of PHI. That holds for both channels, the Verification Portal (Anthropic's site for applying to programs) and the Anthropic account team.

For the last row, tell the account team or Anthropic support which programs the company's organizations use.

The two platforms named in the BAA row also have their own routes to access. On Amazon Bedrock, access comes through AWS. On Claude Models on Google Cloud (Google managed), it comes through the Anthropic account team, and a company that has no account team contacts the Anthropic sales team.